Seeing a tool call in a response's `content` is not enough reason to execute it. With structured outputs on Claude Opus 5.6 or Claude Sonnet 5.6, an SDK stream helper may hand over a final message whose last block is a call with only part of its input, and even a successful response may include fewer calls than Claude made. Two checks guard execution in Claude API code: a streamed response must have reached `message_stop`, and `stop_reason` must equal `tool_use`.